**Do I need to build a dashboard to monitor a long run with the cwc-long-running-agents harness?**

No dashboard code is needed, because everything the agent does in the anthropics/cwc-long-running-agents harness lands on disk. The README suggests four `watch` commands:

```bash
watch -n 2 'tail -20 PROGRESS.md'
watch -n 5 'git log --oneline -8'
watch -n 5 'find screenshots -name "*.png" | tail -5'
watch -n 2 'wc -l < .claude/.evidence-reads 2>/dev/null'
```

In order, they show the agent's own notes, the work it has saved, what it sees, and the number of evidence reads. That last count resets to 0 after each gated write, meaning a write to the results file that the evidence hook guards. Running the commands in a `tmux` grid gives a live view of every primitive.